**Repository settings vanish after raising capacity**

To get more out of his hardware, Viktor restarted his runners with a higher `--capacity`. Soon afterwards, developers working across several repositories noticed that their committed hooks and MCP servers were gone.

His company uses Claude Code self-hosted environments (public beta on Team and Enterprise plans), where the runner process executes cloud sessions. With a `--capacity` above one, or with a `checkout` hook in place of the built-in checkout, a multi-repository session starts in a per-session directory that contains the checkouts. No repository's `.claude/settings.json` takes effect as project settings, and no repository's `.mcp.json` loads. In a hook command, `$CLAUDE_PROJECT_DIR` is that per-session directory, not a checkout.

Viktor can move the needed hooks and permission rules into `~/.claude/settings.json` on the runner host, adjust any hook that treats `$CLAUDE_PROJECT_DIR` as a repository, and restart the runners.